Does a subagent on an unsupported model block mid-session system context in Claude Managed Agents? It does not. Take an agent whose primary model is Claude Opus 4.8 and whose subagent runs Claude Sonnet 5: the model check passes, since Claude Opus 4.8 is supported and the subagent's model is not considered. The reason is that the event in question, `system.message`, lands on the primary thread only, so the check covers just the primary model.